Custom tools in self-hosted sandboxes are a beta capability of Claude Managed Agents. They let a worker in your own sandbox run tools implemented in your code. Two platforms support them, each at beta status: the Claude API and Claude Platform on AWS. The beta header that applies is `managed-agents-2026-04-01`.